An object that won't go away after you remove an Argo CD-managed install of a Claude Enterprise MCP tunnel has a specific fix. By then you should have disabled automated sync first, run the Helm stop commands minus `helm uninstall` and its leading `&&`, and deleted the install's Application once the pods were gone. Remaining renewal pods are acceptable. To release the lingering object, use a tool such as `kubectl edit` to remove the finalizer `argocd.argoproj.io/hook-finalizer`.